**Rate limit of the Claude Enterprise Admin API spend limit endpoints**

The rate limit for the spend limit endpoints of the Claude Enterprise Admin API is 60 requests per minute per organization. All eight endpoints, meaning the four for spend limits and the four for spend limit increase requests, draw on this one shared allowance. Any request over the limit returns 429 Too Many Requests. The API is in public beta and is offered to organizations on Enterprise plans with usage credits enabled.